Where the data lives decides how a PHP program prepares a Claude Files API upload. A file opened with `fopen()` takes one route, while content held in a variable takes another and is given a file name. The Anthropic PHP SDK (0.43.0 or later for `$client->files` with no beta header) covers both in the `Anthropic\Core\FileParam` class, through `FileParam::fromResource()` and `FileParam::fromString()`:

```php
use Anthropic\Core\FileParam;

$opened = $client->files->upload(
    file: FileParam::fromResource(fopen('upload_me.txt', 'r'), contentType: 'text/plain'),
);
$inMemory = $client->files->upload(
    file: FileParam::fromString($content, 'name.txt', contentType: 'text/plain'),
);
```

In the second call, `'name.txt'` is the file name.